Breaking out of a stream loop on every idle event is a bug in PHP code for Claude Managed Agents (beta), because one kind of idle means the session is waiting on the client. Quitting at that moment stops the program from listening while the work is still open. The distinguishing detail is the stop reason attached to `session.status_idle`: streaming continues when its type equals `requires_action` and ends for any other type.

```php
if ($event->type === 'session.status_idle') {
    if ($event->stopReason->type !== 'requires_action') {
        break;
    }
    // otherwise keep streaming
}
```